**Q: We launch Claude Code self-hosted runners on demand in Kubernetes. If somebody deletes the egress policy by accident, how do I stop new runners from coming up unrestricted?**

Check for the policy in your `spawn-runner` hook, the hook that starts on-demand runners. Once the egress rule for the self-hosted Agent Proxy (public beta) is applied, the hook should start a runner only while that rule is in place. On Kubernetes, give the orchestrator's account `get` on `networkpolicies` in the runners' namespace. Then have the hook exit with a retryable status when the policy is missing:

```bash
timeout 10 kubectl -n claude-runners get networkpolicy claude-runner-egress >/dev/null || { echo 'egress policy check failed or timed out' >&2; exit 1; }
```

The command exits 1 if the lookup fails or runs past 10 seconds.